The `active_seconds` value inside the `usage` object of a Claude Managed Agents (beta) session is the duration on which the session's runtime cost is priced. It accumulates whenever one or more of the session's threads is running. When threads run concurrently, the overlapping stretch enters the total a single time.

```json
{
  "usage": {
    "active_seconds": 342.5
  }
}
```

This excerpt describes a session that had at least one thread running for 342.5 seconds.